Coaches at a swimming club's software vendor heard that Claude can now read the private meet-results service, so they opened claude.ai and searched the connector list. Nothing appeared, although the developer's own API calls work.

The developer built an MCP tunnel on Claude Platform, a research preview link between a workspace and private Model Context Protocol (MCP) servers. Such a tunnel is active under two conditions: it has an active CA certificate, and its tunnel stack (the `cloudflared` connector and proxy inside your network) is connected. From then on, Claude Managed Agents and the Messages API can reach the MCP servers behind it.

The claude.ai app is not on that list, because tunnels created through the Claude Console are not offered there as connectors. Using the same servers from claude.ai takes a separate MCP tunnel in Claude Enterprise, with its own network requirements and security model.